Access to `/var/run/docker.sock` from inside a sandbox effectively amounts to access to the host system, since the Docker socket can be exploited to reach it. This is one case of a wider privilege escalation risk: a Unix socket may lead to a powerful system service and so to a sandbox bypass. In Anthropic Sandbox Runtime (srt), the setting that can open such access inadvertently is `allowUnixSockets`, and users are encouraged to weigh each socket carefully before letting it through.